An onboarding report may need to group organization invites by outcome. The Claude Admin API does not limit its invite list to open invitations, so accepted and expired ones arrive mixed in with pending ones. A freshly created invite, from `client.organization.invites.create(email="user@example.com", role="developer")` in the Python SDK, already carries `id`, `email` and `expires_at` along with the field that does the sorting, which is `status`. Creation itself accepts only an `org:admin` access token by default in Claude Console organizations.

```python
client = anthropic.Anthropic()

by_status = {}
for invite in client.organization.invites.list(limit=10):
    by_status.setdefault(invite.status, []).append(invite.email)

print(by_status)
```